**The "Help Improve Claude" setting on consumer plans**

Anthropic's consumer products, which include Claude Free, Pro and Max, give each user control over whether their data is used to improve Claude. The control is a toggle labeled "Help Improve Claude." It lives on the Privacy page inside Settings, and it has two positions, on and off. It is also called the model training setting or the model improvement setting.

The choice is never locked in. Someone using the Claude.ai consumer products can return to their privacy settings whenever they like and change whether Anthropic is allowed to use their data for this purpose.

The toggle reaches further than chat. It governs coding sessions as well as conversations, and that includes Claude Code when it is used from an account on Free, Pro, Max or a similar consumer plan. A Pro subscriber who chats with Claude in the browser and also runs Claude Code from the same account manages both kinds of activity with this single switch.

These rules describe consumer accounts only. Anthropic's commercial products, such as Claude for Work and the Anthropic API, are covered separately, so a person using one of those should not assume that the consumer instructions apply to them. The first question to ask is which kind of product is in use, because the "Help Improve Claude" steps are written for the consumer side.